Priya coordinates events for a trade association. Several times a day she copies a Slack discussion into a separate AI chat window, waits for an answer, and pastes it back for her colleagues. She would like help that stays inside Slack, and she assumes getting it would mean a software request to IT.

Claude Tag fits this. It is Claude working in a Slack workspace. Priya mentions `@Claude` with a task, Claude works on it in that thread, and Claude posts the result there:

```text
@Claude learn what you can about my role from this workspace, then tell me three tasks you could take off my plate this week.
```

As a user she has nothing to install or configure. If `@Claude` is in her channel she can use it, unless her admin has restricted who can invoke Claude.